So that the person running an incident is spared from keeping the update schedule, @Claude in Slack can be told to hold the cadence itself: "every hour until resolved". One-off requests fit two moments during a real incident, namely when a late arrival joins and when a stakeholder wants to know where things stand. The request is "@Claude sitrep", short for situation report, and both uses come from step 3 of the rollout suggested in the claude-tag-oncall README.